Can an agent's bill shrink while its answers stay as good? On Claude Platform it often can, since the majority of agent requests hold tokens with no influence on the result. Cutting them seldom harms quality, but savings are not assured, and not every method reduced cost in Anthropic's measurements. Four methods limit what enters a request: programmatic tool calling, tool search with deferred loading, image resizing, and the web fetch tool's dynamic filtering. Together they are called input trimming. Two more, automatic compaction and context editing, govern what a long conversation keeps, and they form the context lifecycle group.